**Upgrade planning: versions that change how Enterprise Admin Console settings behave**

The Enterprise Admin Console supplies settings to Claude Desktop and, once a developer signs in to the organization, to Claude Code in the terminal and in VS Code. Some saved values change their effect when a computer is updated, so plan around these versions.

**Claude Code 2.1.336: AWS GovCloud hosts.** This applies to an Amazon Bedrock connection in AWS GovCloud with **Bedrock base URL** left empty. The hosts that the terminal must reach depend on the version:

| Claude Code version | Hosts |
|---|---|
| Before 2.1.336 | `bedrock-runtime.<region>.amazonaws.com`, `bedrock.<region>.amazonaws.com` |
| 2.1.336 and later | `bedrock-runtime-fips.<region>.amazonaws.com`, `bedrock-fips.<region>.amazonaws.com` |

Claude Desktop uses the FIPS pair too. Allow all four hosts for as long as developers run mixed versions.

**Claude Code 2.1.340 and 2.1.345: in-app cloud sign-in.** In-app sign-in means that the app signs the user in to the cloud provider. Claude Code reads the **Connection** page fields that Claude Desktop reads. In-app Google sign-in arrives in 2.1.340. In-app Workforce Identity sign-in and in-app Entra ID sign-in arrive in 2.1.345, with one exception: when the sign-in flow is `broker`, Claude Code doesn't sign developers in until you allow browser sign-in. Finish the sign-in setup before developers install the version that brings it.

**Claude Desktop 20.24353.0: JSON settings in Code sessions.** More of the JSON on the console's **Claude Code** page starts to apply in Claude Desktop, and values that you saved earlier count. If `autoMemoryEnabled` is `false`, Code sessions on the computer run without Claude Code's own memory. If `claudeMd` holds text, Claude follows it as instructions in those sessions. Reread both values before the update goes out.